**Three Kinds of Marketing Evidence Compared in the performance-report Skill**

The performance-report skill in Anthropic's Marketing plugin comments on three sources of evidence that a marketer may use: what customers say, what tracking records, and what tests show.

| Evidence | What it is | The skill's assessment |
|---|---|---|
| Self-reported attribution | Answers to "how did you hear about us?" | Useful qualitative color, unreliable as quantitative data |
| Tracked attribution data | Credit for a conversion assigned to marketing touchpoints | Always incomplete |
| Test results | Outcomes of experiments designed to validate a hypothesis | To be documented regardless of outcome |

Customer answers have a place in a report as texture, according to the skill, but they should not be relied on as numbers.

Attribution data from tracking has a different weakness. The skill traces its incompleteness to cross-device and cross-channel tracking gaps, and it states the limit without exception: the data is always incomplete. The skill accordingly advises using attribution directionally, not as absolute truth.

Test results are handled as a record to be kept in full. The skill advises documenting all tests and their results and sharing the learnings across the team. Two outcomes that might look disappointing receive specific mention. A failed test is described as valuable information. A test that confirms the status quo is, in the skill's words, "not a failure", since it builds confidence in the approach already in use.